Six months after launch, the reporting bot at an esports league gets a feature request: show a member list beside the usage numbers. Its credential for the league's Claude Enterprise organization holds only `read:analytics`, and the developer looks for a way to extend it.

An Enterprise Admin API key, the scoped credential for a Claude Enterprise organization, can't gain a scope after it is created. Every scope that a program needs has to be listed up front and selected at creation.

The way forward is replacement. The primary owner, who can select any scope, creates a new key on the API settings page in claude.ai with both `read:analytics` and `read:members`. The developer switches the bot to the new key and checks that its calls succeed. The old key is then deleted on the same page.